A pitch book may call for one slide that profiles a company in four quadrants: Overview, Business, Financials, and Ownership. This one-page format is called a strip profile. In Anthropic's Investment Banking Plugin, from the anthropics/financial-services repository, it is built on a PPT template and keeps to that template's margins and branding. The command that generates it is `/one-pager [company]`:

```
/one-pager Target
```